Enterprise deployment of Claude Code covers three platforms: Amazon Bedrock, Vertex AI and Microsoft Foundry. It is one of the topics a platform team works through when setting up controls for an organization. In the approximate rollout order of the Claude Academy AI-native SDLC playbook, enterprise deployment follows managed MCP and precedes enterprise network configuration.